**Allowing `/login` to a gateway on the organization's public IPv4 addresses**

Some organizations host their Claude apps gateway on a public IPv4 block that they own, and want Claude Code users to reach it with `/login`. Administrators gained a control for this case on September 10, 2026, when Claude Code 2.1.268 shipped. They could permit the login through managed settings, and the setting introduced for that purpose was `gatewayInternalNetworks`.